To follow sixty helpers proofreading assembly manuals, a furniture maker's developer planned to open a stream per helper just to learn when each starts and stops. He also feared that sixty was too many.

Claude Managed Agents (beta) makes both concerns smaller. The threads of a dynamic workflow run behave like other child threads: their thread webhooks are sent, and their lifecycle events, `session.thread_created` and the `session.thread_status_*` events, are cross-posted to the primary thread. The primary stream alone therefore shows status changes. Message events are not cross-posted, so reading what a helper says still means reading or streaming that thread. Because the primary thread's own status events arrive on the same stream, the code should check `session_thread_id` to see whose status changed.

The 25-child-thread limit doesn't count a run's threads. A run has a separate thread limit, and exceeding it ends the run with `thread_limit_error`.